**How many browser actions does Claude get out of the box, and is that number the ceiling?**

The default count is 27, and it can grow. Claude's browser use toolset, declared as `browser_toolset_20260801`, bundles its operations as member tools, each one a separate action that Claude can request from the browser your application runs. Among them are `navigate`, `read_page`, `left_click`, and `screenshot`.

Beyond the default 27 there are four optional members. They become available only when you enable them, which brings the total to 31. If you declare the toolset in `tools` and change nothing else, plan for the 27 default members.